**Q: I assumed Claude Code is only useful one file at a time, so a big data model refactor would be out of reach. Is that so?**

Anthropic claims the opposite. Its article on the key benefits of agentic coding says Claude Code, an AI agent that executes development tasks autonomously, specifically excels at multi-file operations that traditionally require deep system knowledge. According to the article, Claude Code reads the entire project structure, understands build configurations, recognizes framework conventions, and maintains consistency across changes. For a refactor of a data model that affects dozens of components, Anthropic says Claude Code ensures every reference updates correctly, all type definitions align, and database migrations handle edge cases properly.